"Why didn't my reminder arrive, and did last month's promotion earn anything?" The question comes from a fitness app's community manager, who has never written a database query and usually waits for an analyst to answer such things.

According to its listing in the Claude marketplace, the Pushwoosh ManyMoney plugin handles both halves of the question. It can diagnose why a message failed, and it can generate revenue and campaign analytics. The listing says this happens without the user leaving the chat or writing SQL. The plugin connects an AI client to the user's Pushwoosh project and takes natural-language prompts, so the manager would ask about the failed reminder and then about the promotion's revenue in plain words, in the same conversation.